**A 400 error when a request ends with an assistant message**

Claude Opus 5.5, Claude Sonnet 5.5, Claude Fable 5.1 and Claude Haiku 5.5 all respond with a 400 if the last entry in a request's `messages` has the assistant role, as in this Python SDK entry:

```python
{"role": "assistant", "content": "Here is the JSON requested:\n{"}
```

On the legacy Claude Haiku 4.5, that same entry is accepted and makes the model skip its preamble and continue directly with JSON, at the price of any chain-of-thought reasoning ahead of the JSON. This technique, shown in the Claude Cookbook's JSON mode recipe of March 3, 2024, is called prefill.